**Gap is far bigger than rounding. Checklist?**

*Summed project rows vs. ungrouped total, Usage and Cost Analytics API.*

For the beta reports by project and project tag (header `analytics-usage-cost-2026-08-24`), work through four checks in this order:

1. Make sure your sum includes the rows with no project or no tag value.
2. Compare the `data_refreshed_at` timestamp of the grouped report with that of the total. Different values mean the data was refreshed between the requests, so send both again.
3. With matching timestamps, confirm that you read every page of the report.
4. If no page was skipped, send both requests again anyway, because results can change between pages.

The total here is the same request with its group-by values left out.